**Q: I always put behavior instructions in the system prompt. Why would a "make slow commands faster" instruction for Claude Opus 5.6 be different?**

Because placement changed the result in Anthropic's testing. For tasks slowed by tests, builds, or scripts, Anthropic provides a reminder that opens like this:

```text
One of your commands was slow. From now on, make slow commands finish sooner.
```

Sent as a system message during the conversation, the full reminder cut average time by about 15 percent, with similar quality and slightly higher cost. Placed in the system prompt, the same text helped less, at about 8 percent.

Use the system message, then. Send it whenever a command takes longer than 15 seconds, at most once per minute, and keep each one in the conversation history.